**Q: A teammate's payload for Claude on Google Cloud (Google managed) has no `model` key. Did they forget it? I thought every Messages request named the model in the JSON.**

They didn't forget it. In Anthropic's example of the Claude Messages API on Google Cloud (Google managed), the model ID is part of the URL, directly before `:rawPredict`, and the JSON request body has no `model` field:

```
https://aiplatform.googleapis.com/v1/projects/$ANTHROPIC_VERTEX_PROJECT_ID/locations/global/publishers/anthropic/models/claude-opus-5-5:rawPredict
```

Here `claude-opus-5-5` follows `models/` in the path, and a matching body looks like this:

```json
{"anthropic_version": "2026-10-21", "max_tokens": 1024, "messages": [{"content": "Hello, world", "role": "user"}]}
```

Your habit fits other platforms. The Microsoft Foundry and Google Cloud (Anthropic managed) examples both put `"model": "claude-opus-5-5"` in the body.